A policy manager at a food manufacturer has half an hour with counsel tomorrow. Her industry association is also preparing a response to the same proposed rule, and she wants to use the meeting well. The brief that the `comments` skill offers to non-lawyers, in the regulatory-legal plugin of Anthropic's claude-for-legal repository, names both risks and questions. According to the skill, what could go wrong includes adverse admissions, inconsistent prior positions and coordination-of-comment concerns with trade associations. It lists three things to ask the attorney: whether to file at all, whether to file jointly through a trade group, and whether there are positions the company should not take. The trade association risk and the joint filing question both bear on her situation.